**Q: I'm new to the organization endpoints in the Claude API. We have a few teammates starting, and I'd like to bring them into our organization by API and then see who's been invited. Which calls do that?**

Two endpoints in the Claude API beta reference cover this, and they share one path. Create Invite is a `POST` that invites a user to join the organization by email. List Invites is a `GET` that lists the organization's invites, which is how you review the invitations for your teammates.

```
POST /v1/organizations/invites
GET  /v1/organizations/invites
```

The HTTP method is the only difference in how you address them: `POST` to `/v1/organizations/invites` invites someone, while `GET` on `/v1/organizations/invites` reads the list back.